Marisol runs a small photography studio and keeps years of client galleries on the laptop where she lets Claude tidy her folders. She worries that one forceful delete command could wipe a whole directory, and she would like a ready-made guard to start from.

The hookify plugin, in the GitHub repository anthropics/claude-plugins-official, ships one. Hookify creates custom hooks that prevent unwanted behaviors, and each rule is a lightweight markdown file with a pattern to watch for and a message to show on a match. Its example file `plugins/hookify/examples/dangerous-rm.local.md` defines a rule named `block-dangerous-rm`, whose job is to block dangerous `rm -rf` shell commands. The rule's own message gives the reason: such a command "could delete important files." Marisol can open that file to see a complete rule, with no need to edit a complex `hooks.json` file.